`version` in a Claude Code plugin's manifest, `.claude-plugin/plugin.json`, overrides the `version` given in the marketplace entry that lists the plugin. The rule holds regardless of the entry's `strict` field. It runs in the opposite direction from `defaultEnabled` and display fields such as `displayName`, where the marketplace entry's value wins. With the manifest below, the plugin's version is `1.2.0` even if the entry states another one.

```json
{
  "name": "deploy-tools",
  "version": "1.2.0"
}
```